**Q: I've just added Legal Builder Hub to Claude and honestly have no idea which of the community skills suit my kind of work. Where am I supposed to begin?**

Begin with `cold-start-interview`, one of the skills in the Legal Builder Hub plugin. It is a practice-profile interview: it asks what kind of lawyer you are, then recommends a starter pack of community legal skills and installs it. The skill's own description on the Claude marketplace presents it as the entry point, saying "This IS the cold start for the whole ecosystem". You don't need to know skill names in advance, since the recommendations follow from what you tell it about your practice.